**Interpreting one `purview_sensitivity_labels` value, step by step**

The Compliance API can attach `purview_sensitivity_labels` to a file that a Claude Enterprise member uploaded. The field describes the file's Microsoft Purview sensitivity labels (MIP labels), the classifications such as Confidential that organizations apply to files. The feature is in beta. Ask these questions in order.

**1. Is the field present and non-null?** If not, stop: Anthropic recorded no answer, and the file can still have a label. Causes include an organization that doesn't get labels, an upload from before labels were on, and some ways of adding a file.

**2. Is `type` a known value?** The four are `found`, `unreadable`, `not_applicable`, and `not_checked`. Handle anything else as `not_checked`.

**3. Did Anthropic read labels?** Three values say that it did not:

- `not_applicable` marks a kind of file that Anthropic doesn't read labels from, such as an image.
- `unreadable` means that a label couldn't be read, for example from a damaged, password-protected, or older-format Office file.
- `not_checked` means that the labels weren't read, as with files over 30 MiB, or that the read didn't finish.

**4. With `found`, what is in `labels`?** A response can look like this:

```json
{
  "purview_sensitivity_labels": {
    "type": "found",
    "labels": []
  }
}
```

An empty array is valid. The array holds at most 16 labels and can be incomplete, so `found` doesn't promise the full set.

**5. How far can the values be trusted?** They are read from the file. Any person with edit access to that file could have altered or removed them before the upload.